**Can I slip partial output into the first running result while I'm retrying?**

*I dropped Claude's response from `messages`, so my last message still has the initial `status: "running"` block. The job has since produced some lines but isn't done.*

Leave that block untouched. With async tools on the Claude Messages API, output doesn't belong in a call's first running result, and the message can't take a second result for the same call.

You have two options. Keep waiting and include the new output in the call's final result. Or, if Claude needs it sooner, send the request again as it stands, and once Claude has responded, deliver the output as a late result, meaning another `tool_result` block for that call.